To show what Claude did and how they prompted it, the Anthropic DevRel team publishes demos that pair a finished result with an account of how it came about. These "art-of-the-possible" demos live in the `demos` directory of the GitHub repository anthropics/claude-code-playground. Readers should treat them as a record of the team's own work, since the repository says its contents mean "here is what we did", not "here is what you should do". Examples there may break as Claude Code, the Claude API and the models change.